After several rounds of tweaks, a freelance translator finally has a bucket list app from Claude that looks exactly the way she likes. Now the holidays are coming and she wants a place to collect present ideas. She dreads explaining the fonts, colors and spacing all over again.

The hard work of defining the feel is already done, so she can ask Claude to apply that aesthetic to a different tool. A single sentence carries the request: "Make me a gift ideas app with this exact visual style." The same approach works for other projects later, as in "Use this same design system for a reading list tracker." She only has to describe what the new tool should do.